**How do I flip my own camera preview like a mirror in the Zoom Video SDK for Web?**

Call `mirrorVideo` on the media stream. The Zoom plugin's Video SDK for Web reference (anthropics/knowledge-work-plugins) shows it taking a boolean: `true` enables mirroring and `false` disables it. Mirroring is described there as useful for self-view, meaning the picture of yourself that you see during a session.

```javascript
const stream = client.getMediaStream();

await stream.mirrorVideo(true);   // Enable mirror
await stream.mirrorVideo(false);  // Disable mirror
```

The stream comes from `client.getMediaStream()`, where `client` was created with `ZoomVideo.createClient()`. Since `getMediaStream()` only works after `client.join()` has completed, fetch the stream once the session is joined and then toggle the mirror on it.